**Opening Claude's draft without touching the mouse**

Dev, an accountant with a sore wrist, has put his mouse away for the month. Claude has produced a report in their conversation, and he needs to open it and get inside.

The report is an artifact, and an artifact in a conversation opens entirely by keyboard. The steps move focus, which is where the next key press goes:

1. Press Tab until focus reaches the artifact in the conversation.
2. Press Return (Enter on Windows). The artifact opens in a panel beside the conversation, and focus moves to that panel.
3. Press Tab to step through the buttons in the panel's header.
4. Keep pressing Tab to enter the artifact, which sits below the header.

Shift+Tab takes Dev back from the artifact to the header. In Safari, Tab can skip buttons and links, and Option+Tab is the replacement when it does.